Image inputs and the Messages API both reached Anthropic's TypeScript Bedrock SDK on the same day, 2024-03-04, in versions 0.8.0 and 0.9.0 respectively. The beta method for creating messages has no single introduction date in the release history of `@anthropic-ai/bedrock-sdk`: the entries for 2024-10-22 (0.11.0) and 2025-05-09 (0.21.0) each report adding `beta.messages.create()`.